# Troubleshooting: Claude Tag federated agent access is missing or unused

Federated agent access is the Claude Tag feature that identifies Claude to your gateway, AWS role, Google Cloud identity, or authorization server with a short-lived signed token. These entries cover cases where it seems absent.

## The console has no Federated agent access entry

Look in the left navigation under **Claude Tag**, which is where **Federated agent access** appears. The entry is left out when an organization's compliance configuration excludes federated agent access.

## The system is connected, but Claude doesn't use it in any channel

Check whether the connection went into a bundle that was created in the connect dialog. A bundle is what carries a connection to places in Slack, and one made that way applies to no place until an admin chooses some. On the **Bundles** tab, select the bundle, add places under **Where it applies**, then click **Save changes**. You can also choose the places from the connector's page.

## It isn't clear which bundle holds the connection

Open the connector on the **Claude's connectors** tab and read its **Access from** table. The bundle's name is in the **Set by** column.

## It works in a channel but not in a member's direct message

This is expected when the member has connected a Claude account. A one-to-one direct message from that member runs under the individual's own account, and federated connections don't work there. They work in Slack channels, where Claude acts under the organization's agent identity. Make the request in a channel where the connection applies.